**Briefing: Code with Claude London, May 19, 2026**

Anthropic held its Code with Claude London event in London on May 19, 2026. After the event ended, 24 recordings of its talks were made available, organized so that viewers could pick a track and watch its sessions. Nine of those recordings are described below.

The opening keynote had five speakers, all from Anthropic: Angela Jiang, Boris Cherny, Cat Wu, Katelyn Lesse and Lisa Crofoot.

Six further recorded sessions were also given by Anthropic staff:

- Ralph Ramos presented "What's new in Claude Code."
- Daisy Hollman presented "Beyond the basics with Claude Code."
- Ravi Trivedi presented "Memory and dreaming for self-learning agents."
- Lucas Smedley presented "Picking the right model."
- Dan Cary presented "Designing with Claude: From prompt to production."
- Michael Cohen and Harrison Stall presented "How to get to production faster with Claude Managed Agents."

Customers spoke in London as well. Niklas Gustavsson of Spotify gave a talk titled "Coding is no longer the constraint: Scaling devex to teams and agents at Spotify," in which "devex" is short for developer experience. Base44 was represented by Gabriel Grinberg and Yoav Orlev, whose session was called "From one person to 80: Scaling a hypergrowth engineering org with Claude Code."

The keynote, the six other Anthropic sessions and the two customer talks add up to nine, so 15 of the 24 recordings from the May 19 event are not named in this briefing.